A progress display that expects the conversation summary word by word will get nothing partial from the Claude Messages API. Reply text streams incrementally, but a summary from threshold compaction (`compact_20260112` edit, beta `compact-2026-01-12`) does not. The stream opens the block with `content_block_start`, delivers the entire summary in exactly one `content_block_delta`, and closes with `content_block_stop`. This is the streaming behavior of the `compaction` block.